Exit code 4 signals that a reused or restarted sandbox exceeds base plus today's ceiling (`exceeds_boundary`), and that is the only proof outcome for which openshell-policy, the Claude Managed Agents reference on NVIDIA OpenShell, rebuilds it from a freshly proved starting policy. When the proof gives no answer, because the ceiling is untrusted, agentpolicy failed, or the prover returned `unsupported`, `inconclusive`, `invalid_input` or `error`, the sandbox survives but gets no worker. Sandboxes built for a different profile or agent, or missing the base rules, are replaced without a proof. The command behind this check is `verify-sandbox`.